**Q: We set `builtinBrowserDefaultDomainPolicy` to `block`, so the built-in browser talks only to the sites we allow. That still holds, yes?**

Not fully. In third-party (3P) deployments with that policy at `block`, Claude Desktop v20.3155.1 (2026-12-24) let an allowed page load scripts and images from other sites and send data to them. A page on your allowed sites can therefore contact hosts that you never listed.

To limit this, use `allowedEgressHosts`: list the hosts that you allow there, together with your allowed sites. That fix has a trade-off, because Claude's commands can reach the hosts in `allowedEgressHosts` too. Add a host for the browser's sake only if you also accept commands connecting to it.